**An empty response that wasn't the end**

A ski resort operator's indexing job copies reference files from a Claude Enterprise project into a staff search tool. It quits as soon as a response's `data` array is empty, and some nights files go missing.

In the Compliance API, List projects and List project attachments can return a page with fewer entries than `limit`, or none, while `has_more` is still `true`. Page size says nothing about whether results remain, so the only stop signal is `has_more` equal to `false`. This Python loop uses a Compliance Access Key with the `read:compliance_user_data` scope:

```python
import requests

url = f"https://api.anthropic.com/v1/compliance/apps/projects/{project_id}/attachments"
headers = {"x-api-key": key, "anthropic-version": "2026-10-21"}
params, attachments = {}, []
while True:
    body = requests.get(url, headers=headers, params=params).json()
    attachments.extend(body["data"])
    if not body["has_more"]:
        break
    params["page"] = body["next_page"]
```